**Background agents that keep running after you interrupt Claude in VS Code**

If background agents are still at work after you interrupt a turn in the Claude Code VS Code extension, that is intended. To end one, open the agent map and stop it there; each agent is stopped individually. The behavior dates from version 2.1.286, released September 30, 2026, which limited both Stop and the Escape key to the turn in progress.